**Legal Data Hunter: One Server for Law from Many Jurisdictions**

Legal Data Hunter is a plugin listed in the Claude marketplace for searching legal documents. Its tagline there reads: "Search 23M+ legal docs in 160+ jurisdictions." According to that listing, Claude reaches the whole collection through one MCP server, the connection that supplies Claude with the plugin's tools. A single server therefore stands in front of more than 23 million documents drawn from more than 160 jurisdictions.

Breadth across legal systems is the project's stated ambition. Legal Data Hunter says it is "trying to build the world's first omni-jurisdictional legal database," meaning a database meant to span all jurisdictions rather than one country or court system. The wording describes an effort under way and not a finished result, and the claim to be first is Legal Data Hunter's own.

The documents, by Legal Data Hunter's account, are ingested directly from official registries. Six of these registries are named in the listing:

- Légifrance
- EUR-Lex
- BOE
- RIS
- the Bundesgerichtshof
- the European Court of Human Rights

Beyond those six, the listing counts "180+ more." The three figures measure different things and are easy to confuse: 23M+ is the number of documents, 160+ is the number of jurisdictions, and 180+ is the number of additional registries besides the ones named.